Teams that read Claude Code's OpenTelemetry output see two differences from version 2.1.312 onward. First, a remote MCP server with a fixed URL, when it is declared by a plugin from the official Anthropic marketplace, shows up under its real name instead of `custom` in `mcp_server.name`. Second, one event no longer arrives at all, because Claude Code ceased sending `claude_code.safety_event`.